The canva-creator skill from Anthropic's small-business plugin handles social rows and email rows differently in the example workflow of its gotchas file. For a calendar of 6 social rows and 2 email rows, Stage 3 drafts 6 social captions and 2 full emails, each email written as plain text with a subject, preheader and body. Stage 4 then stages the 6 social posts in HubSpot and surfaces the 2 emails inline so the owner can copy them into their email tool.